**Q: Changed only the model name to `claude-fable-5` and now every call fails with a 400. What should I check?**

Look for two things in the request. At their June 9, 2026 launch, Claude Fable 5 and Claude Mythos 5 both returned a 400 error for either of these.

The first is a manual extended thinking budget, where you fix the number of thinking tokens yourself:

```
thinking: {type: "enabled", budget_tokens: N}
```

Adaptive thinking was the only thinking mode on these models, so manual budgets were not supported.

The second is assistant prefill, where your request supplies the opening of Claude's reply for the model to continue. Each one causes the error independently, so remove both if your code uses both.